**Q: Small company here, and we never set up an identity provider or SSO. I'd still love to turn on a Claude connector for the whole team in one go. Possible?**

It is, with Claude-issued auth, a beta option of Enterprise-managed auth on the Team and Enterprise plans. Claude indicates to the connector which user signed into Claude, under an issuer URL that is unique to your organization, so neither an identity provider nor single sign-on (SSO) is required, although enforcing SSO for your Claude organization is still recommended. Users are matched at the connector by email address, so each person's Claude email must match the email on their account in the connected service. Only connectors whose provider supports Claude-issued auth can use it, and some providers have their own requirements, such as SSO on their side.